**I want to add audience and priority hints to my MCP resource. Do they sit next to `uri` and `name`, or somewhere else?**

They go one level down. A resource in the Model Context Protocol (MCP) specification version 2026-07-28 keeps these optional hints together in an `annotations` object, and that object is what sits beside `uri` and `name`:

```json
{
  "uri": "file:///project/README.md",
  "name": "README.md",
  "title": "Project Documentation",
  "mimeType": "text/markdown",
  "annotations": {
    "audience": ["user"],
    "priority": 0.8,
    "lastModified": "2025-01-12T15:00:58Z"
  }
}
```

This README is marked as intended for the user, rated 0.8 on the importance scale of 0.0 to 1.0, and stamped with its last modification time in ISO 8601 format.